Claude Code is grounded in two general tools, according to Anthropic's April 2026 article on agent harness design: a bash tool, and a text editor tool for viewing, creating and editing files. The article added that Agent Skills, programmatic tool calling and the memory tool are all built from the same pair. It offered them as instances of Claude composing general tools into patterns that solve different problems.